**Worked example: studying an unfamiliar database with the SingleStore plugin for Claude Code**

Suppose a developer inherits a SingleStore database and has SingleStore's plugin installed in Claude Code. She wants to learn how the database is laid out, understand that layout, and then get an answer from the data.

Her first move is a slash command:

```
/singlestore-explore
```

The command summarizes the database schema and includes shard keys, sort keys and indexes in that summary.

Those terms are new to her, so she asks about them. The plugin's `singlestore-knowledge` skill covers SingleStore fundamentals and performance, and its topics overlap with what the schema summary reports: shard and sort keys are on its list, and so are indexes. It reaches further as well, to rowstore versus columnstore, reference tables, projections and MySQL compatibility gaps. On architecture, it deals with aggregators, leaves and Helios clusters.

With the layout clearer, she turns to the data itself:

```
/singlestore-query
```

She can phrase her question in ordinary language, because this command converts natural language into read-only SQL via MCP (Model Context Protocol). If she later needs to modify data, this command is not the route, since its SQL is limited to reading.

The three pieces divided the work: one command described her schema, one skill covered the concepts, and another command queried the data.